**Blocking with a `TaskCreated` hook**

A `TaskCreated` hook in Claude Code has two ways to block the creation of a task. Exiting with code 2 blocks it and makes the stderr text the message. Returning a JSON decision blocks it and makes `reason` the message:

```json
{"decision": "block", "reason": "Task needs a description"}
```

The outcome is the same for both: Claude Code deletes the task and hands the message back to Claude as the error of the `TaskCreate` tool.